**Q: Before I run the EFS matching script, does it phone home? And must we use that script at all?**

The check for Enterprise Frontier Safeguards (EFS) eligibility runs on your own systems. Anthropic doesn't receive your customer list from it, nor the name of any customer.

The script is one of two permitted ways to do the match. Your Anthropic account team provides both the script and its instructions. You can run the script as supplied, or take the rules laid out in those instructions and apply them with tools you already have. In both cases you compare your customer against Anthropic's eligibility list locally.